ADVISABLE is the label that the privacy-legal plugin's policy-monitor skill gives to its less urgent gaps in sweep mode, the mode that scans saved outputs and compares them with the current privacy policy. It applies when the policy is silent about a practice but does not conflict with it. The skill, part of the anthropics/claude-for-legal repository, describes such processing as defensible without updating the policy, but cleaner with the update.